# Message Batches API: no Async tools, no custom server timeout

The Message Batches API on Claude Platform returns a validation error for each of these Messages API elements:

- `status` on a `tool_result` block
- the `wait_20261101` tool
- `server_timeout_minutes`, the beta Server timeout parameter

The first two belong to Async tools, which aren't available in batch requests. The third is rejected because a batch request uses the default server timeout.